**Client-side digest of `system`, `tools` and `messages`**

A client-side digest is a set of hashes logged with each Claude API request to locate preserved-thinking breaks. Models such as Claude Fable 5.2 and Sonnet 5.5+ bind every thinking block to three parts of the request, and the digest mirrors them: a hash of the canonical `system`, a hash of the name-keyed `tools`, and a hash of `messages` up to each replayed thinking block. The request where the digest changed can then be found without the unpublished `anthropic-thinking-prefix-mismatch` header.